**Choosing between PostToolUse, PostToolUseFailure and PostToolBatch in Claude Code**

Claude Code offers three hook events that run after tools do their work. Each can return `additionalContext`, a string added to Claude's context. Pick by what the message depends on.

**It depends on one tool's result: `PostToolUse`.** This event fires once per tool. When Claude makes parallel tool calls, it fires concurrently for each of them.

**It depends on a tool going wrong: `PostToolUseFailure`.** This event runs when a tool that had started throws an error, or when an MCP tool returns an error result. Choose it for failure logs, alerts and corrective feedback. The returned string is added alongside the error:

```json
{
  "hookSpecificOutput": {
    "hookEventName": "PostToolUseFailure",
    "additionalContext": "Additional information about the failure for Claude"
  }
}
```

**It depends on the set of tools that ran: `PostToolBatch`.** This event fires exactly once with the full batch, after every call in it has resolved and before Claude Code sends the next request to the model. It has no matcher, so it cannot be filtered by tool name. Its string is injected a single time ahead of the next model call:

```json
{
  "hookSpecificOutput": {
    "hookEventName": "PostToolBatch",
    "additionalContext": "These files are part of the ledger module. Run pytest before marking the task complete."
  }
}
```

Suppose Claude reads two files of a ledger module in parallel. A `PostToolUse` hook fires twice, once for each read. A `PostToolBatch` hook fires once, sees both reads, and can add one reminder about the module.